**I built a handler that waits for Claude Security's "scan completed" webhook event before kicking off a report. It never fires anymore. Is my webhook misconfigured?**

Fixing the configuration won't bring that event back. In the new Claude Security experience, which replaced the version retired on November 23, 2026, scan completed events are no longer sent. You can still get a webhook when a new finding is added. While you're editing the handler, note a second change: finding IDs are now strings, so your code needs to treat them as strings. Claude Security is available in beta for users on Claude Enterprise plans.